`handle_server_tool_conversation` below is a bounded Python retry loop for `pause_turn`, the Claude Messages API stop reason for a server-tool loop at its iteration limit. It sends up to `max_requests` requests, returns the first response that isn't paused, and carries any container ID forward. When the turn remains paused after the final request, the last response is returned.

```python
def handle_server_tool_conversation(client, user_query, tools, max_requests=5):
    messages = [{"role": "user", "content": user_query}]
    container_id = None

    for _ in range(max_requests):
        response = client.messages.create(
            model="claude-opus-5-6",
            max_tokens=4096,
            messages=messages,
            tools=tools,
            container=container_id,
        )
        if response.stop_reason != "pause_turn":
            return response
        messages.append({"role": "assistant", "content": response.content})
        if response.container:
            container_id = response.container.id

    return response
```